**RFC 9728 metadata on the MCP server**

RFC 9728 metadata describes an MCP server that agents reach with tokens obtained through workload authorization grants from a self-hosted Claude Managed Agents deployment. The owner serves it with no redirect at the well-known address, and at any `resource_metadata` address given in the server's `401`. Its `resource` is the URL that agents call, and `authorization_servers` includes the authorization server's exact issuer URL.